**Late-stage deal, a competitor just showed up, and the buyer has objections. Which Sales plugin skills from Anthropic fit?**

Look at the Deals group of Anthropic's Sales plugin, published in anthropics/knowledge-work-plugins.

`handle-objection` works through an objection or competitive threat using responses and proof points from your own history. `competitive-intelligence` gives the play against a named competitor in a deal, plus win/loss patterns and battlecards across your book.

To get to signature, `close-plan` builds a business case and mutual action plan covering why buy, why now and the dated path to signing. When the deal's details change, `update-opportunity` updates the stage, close date, next steps, amount or forecast category, and shows a before and after.